**MCP task cancelled because it asked a question**

An MCP task is a long-running tool call that a Model Context Protocol server runs as a job, and such a task can ask you a question partway through. When Claude reports in a Claude Code cloud session or a claude.ai chat that the task was cancelled because it asked you something, that session or chat gives you no way to answer. The next step is to start the task again from an interactive Claude Code terminal session.